**Rules assumed by every tunnel repair command**

The setup repair commands for Claude Enterprise MCP tunnels share a few defaults that hold unless a step says otherwise:

* Helm commands use `values.yaml` and the name `mcp-tunnel`.
* Docker Compose commands run in the install's deployment directory.
* An install with another name uses it in place of `mcp-tunnel` in each step and command, linked procedures included.
* Argo CD and `kubectl apply`, including Kustomize, follow the Helm instructions wherever they have none of their own.